The chain of levels in Claude for Government Config determines how each setting on the Config page is resolved. It has five levels, in this order:

1. The Anthropic default
2. The tenant
3. Tenant-wide group settings
4. The organization
5. Organization group settings

A value set at any one of these levels becomes the starting point for the levels beneath it. The two group levels hold values for members of directory groups, which the identity provider pushes over SCIM.